**Will a stray environment variable get mixed in with the credential I pass?**

*Our CI image exports several Anthropic variables. We use both Python and TypeScript.*

No. In the Python v2 and TypeScript v1 Anthropic SDKs, a credential passed in code is the only one used, and the client doesn't look in the environment or on disk for another.

Those places matter only when you pass nothing. The client then uses just the first of these that is set:

1. `ANTHROPIC_API_KEY`
2. `ANTHROPIC_AUTH_TOKEN`
3. the profile that `ANTHROPIC_PROFILE` names
4. the workload identity federation variables
5. the active profile on disk (the one the `active_config` file names, otherwise `default`)

If the first two are both set, the client logs a warning once.